**Q: I maintain an MCP SDK and just learned that a vulnerability in it is being actively exploited. Can I ship the fix first and tell people afterward?**

No, the notice can't wait for the fix. Maintainers in the Model Context Protocol (MCP) project who learn of an actively exploited vulnerability or a severe incident must follow the EU Cyber Resilience Act (CRA) escalation rule. You must immediately notify a Core Maintainer or Lead Maintainer in the `#security-disclosures` channel on Discord, and you do so while you fix the problem, so the two happen in parallel.

The Core Maintainer or Lead Maintainer you notify then works with the Linux Foundation CRA steward.